Guests at a ski resort type questions about lift hours and rentals into a concierge chat powered by the Claude API. The resort's developer has heard of a half-price way to send requests and considers routing the chat through it, showing a spinner until the answer appears.

That half-price route is batch processing, and it is the wrong fit for the chat. Batch results are delivered asynchronously within 24 hours. The 24 hours are an expiry window, not a service-level agreement (SLA), so they give the developer no promised response time to build a spinner around. User-facing work should stay on synchronous requests.

The resort can still take the 50% discount elsewhere. A scheduled job that categorizes the past week's guest questions, or an evaluation run of the concierge prompt, is unattended and belongs in a batch. For the live chat, prompt caching remains the free saving.